How much work lands on the application depends on which kind of Claude API tool is in play. If the application must both run the operation and drive the repeated request-and-result cycle known as the agentic loop for a schema it wrote itself, it is using user-defined client tools. If Anthropic performs the operation and the application's part is reading what came back, the tool is a server-executed tool, such as `web_search` or `code_execution`.